Researchers at a genomics institute keep asking their IT lead to let Claude search unpublished biology and medical manuscripts. She is the organization Owner on the institute's Claude Enterprise plan and wants to know which steps are hers.

The feature they want is the bioRxiv connector, which gives Claude access to the bioRxiv and medRxiv preprint servers. On Team and Enterprise plans, an organization Owner adds it this way:

1. Navigate to Admin settings > Connectors.
2. Click "Browse connectors".
3. Click "bioRxiv".
4. Click "Add to your team".

The path for an individual Claude user is shorter and starts in a different menu. That person navigates to Settings > Connectors, finds "bioRxiv" and clicks "Connect". The IT lead can pass those three steps on to the researchers who asked.